Guiding clients through complex HR and payroll processes, while ensuring compliance with local regulations, is the task of one Claude-powered agent described in Anthropic's case study on the customer support platform Decagon. The agent took the place of automated decision-tree logic that the customer had used before. The Decagon customer that made this switch is Rippling, a back-office platform for small businesses.